**Q: If my client opens a notification stream to an MCP server, does it get flooded with every kind of event the server has?**

It shouldn't, because the client chooses. Under the Model Context Protocol (MCP) specification version 2026-07-28, a subscription begins with a `subscriptions/listen` request, and the `params` of that request hold a `notifications` filter naming the event types the client wants. The server MUST NOT send notification types that the client has not explicitly requested. With the filter below, for instance, the client asks only for tool-list changes, so prompt-list, resource-list and resource-update notifications are not allowed on that stream:

```json
"notifications": {
  "toolsListChanged": true
}
```